Lindiwe is a platform engineer at a media company that uses Claude through Google Cloud. She has the `gcloud` tool signed in and wants to edit an environment's text, but she is unsure where to send the request.

On Google Cloud (Anthropic managed), the Claude API's beta Update Environment method lives under `claude.googleapis.com`, with her project and workspace in the path:

```bash
curl https://claude.googleapis.com/v1/projects/$ANTHROPIC_GOOGLE_CLOUD_PROJECT/locations/global/workspaces/$ANTHROPIC_GOOGLE_CLOUD_WORKSPACE_ID/invoke/v1/environments/$ENVIRONMENT_ID \
    -H 'Content-Type: application/json' \
    -H 'anthropic-version: 2026-10-21' \
    -H 'anthropic-beta: managed-agents-2026-04-01' \
    -H "Authorization: Bearer $(gcloud auth application-default print-access-token)" \
    -d '{"description": "Python environment with data-analysis packages."}'
```

The location segment is `global`, and the usual `/v1/environments/{environment_id}` path follows `invoke`. Her bearer token is the output of `gcloud auth application-default print-access-token`. The `anthropic-version` and `anthropic-beta` headers carry the same values as in a direct Claude API call.